Start by asking whether your hand-written Claude API loop already appends an interrupted server-side tool response and repeats the request. If it does, no extra handling code is required, though the number of resumes should still be capped so that the loop cannot run forever. If it doesn't, add a separate block right after each request, so that it runs before the other `stop_reason` checks. That block's job is resuming responses whose stop reason is `pause_turn`.